Code that parses a spend limit from the Claude API should notice the quotation marks around `"50000"` in the example response: the value arrives as a string, not as a number. The same object gives `"USD"` for `currency`, `"daily"` for `period` and the boolean `true` for `is_enabled`. The string-valued field is `amount`, and the response comes from the beta Get Spend Limit endpoint, `GET /v1/organizations/spend_limits/{spend_limit_id}`.